If other participants in a Zoom meeting see a "live streaming" notification where a "recording" notice might be expected, that is the behavior of Raw Streaming in the Zoom Meeting SDK. A different side effect comes with the other raw data method: the SDK user loses local `.mp4` recording while the host keeps the option of cloud recording, which is what happens under Raw Recording. Both effects are documented in the Windows guide of the Zoom plugin for Claude.